**Don't rows always carry their project and tags?**

*I assumed that every row in a Claude usage report includes them. My PHP code reads `claudeProjectID` and gets `null` each time.*

That assumption is the problem. In the Usage and Cost Analytics API's beta reports by project and project tag (beta header `analytics-usage-cost-2026-08-24`), each field depends on how the request groups its rows. `claude_project_id` is `null` on every row unless you group by it, and `tags` is `null` on every row unless you group by a tag. Add the grouping for the field that you want.

Your PHP spelling, `claudeProjectID`, is correct. Java calls the field `claudeProjectId`, and C# and Go call it `ClaudeProjectID`. In C# and Go, `tags` is written `Tags`.